Audit logs and client-side branching both benefit from a machine-readable value explaining why the server paused or refused a tool call. The Claude Managed Agents beta supplies one for calls evaluated under the `auto` policy, whenever the result is `ask` or `deny`. Calls that the server allows come without it, showing only `{"type": "auto", "evaluated_permission": {"type": "allow"}}` as their `evaluation`. The value is named `reason_code`, and it should stay out of anything displayed to end users.